**`blockReadsOutsideWorkingDirectories` in Claude Desktop SSH remote sessions**

`blockReadsOutsideWorkingDirectories` is a Claude Desktop managed setting that reaches the remote host in an SSH remote session, where Claude Code runs on the host. To hide files from shell commands, it needs Claude Code's sandbox dependencies on that host. On a host without them, or on a Windows host, the key still confines Claude's file tools. Shell commands on such hosts can read outside the working directories, and only some of those commands need approval.